A Claude Messages API request that omits `inference_geo` fails if its workspace lacks a default inference geo usable by that request. There are two places to correct this: the request itself, by adding `inference_geo`, or the workspace, by giving it a default. The rejection comes with HTTP status 400 and carries `inference_geo_required` in `error.details.error_code`.